**Q: We have a Claude Tag bundle with a few plugins and want to add one more. If I send only the new plugin's ID in the update, it gets appended, yes?**

No. In the Update Bundle Plugins request, part of Anthropic's beta organization API for Claude Tag, the `plugin_ids` field replaces the Bundle's whole list of Plugins. Sending only the new ID would leave the Bundle with only that Plugin, so include the existing IDs along with the new one.

```
POST /v1/organizations/claude_tag/bundles/{bundle_id}/plugins
```

The field has three cases. A list of IDs becomes the Bundle's full list. Null or an empty list clears the list. Omitting `plugin_ids` from the request changes nothing, so an omitted field and a null field have different effects.